Six steps carry a pull request from checkout to a posted GitHub review. The pull request is first checked out and its context gathered, and then the code changes are reviewed. The user sees the review next and is asked whether it should be posted. Posting comes last and happens only if the user approves. This sequence is the procedure written for Claude in `.claude/commands/review-pr.md`, the `review-pr` command of the anthropics/claude-cookbooks repository.